Two documents puzzle a deputy general counsel working through unscreened files. One email mixes business advice with legal advice. The other is a scan with no sender or recipient shown. How should timeline entries from each be marked?

In the `/chronology` skill of Anthropic's litigation-legal plugin, under the B-mixed privilege posture (sources mixed or not yet screened), they get different flags. `priv: flag` marks material that is confidently or likely privileged: communications with counsel, work-product memos, privileged drafts and joint-defense material. It is also the default for anything uncertain, such as a close dominant-purpose call, borderline litigation contemplation or mixed content, so the mixed email goes there and not in `priv: ok`. `priv: review` is for documents where the call could not be made at all, such as unreadable ones or those lacking sender/recipient metadata, which fits the scan.